**Which recipients get a mod's message after an interruption**

After a user stops a turn in Claude Code v2.1.304 or later, and until their next input, delivery of a mod's message depends on who it's addressed to. A running subagent still gets it. For a finished subagent, the result is `{ isDelivered: false, reason: 'Agent "<id>" was not resumed: <reason>.' }`, with the subagent's id filled in. For a teammate in an agent team, it's `{ isDelivered: false, reason: 'Teammate "<name>" was not messaged: <reason>.' }`, with the teammate's name. `<reason>` stands for why the call was refused. Both results come from `$.session.send`.